# Code review: the model string in a Java Bedrock client

**Change under review.** A service calls Claude Opus 4.6 on Amazon Bedrock's `bedrock-runtime` endpoint with Anthropic's Java SDK (`anthropic-java` and `anthropic-java-bedrock`, version 2.x):

```java
MessageCreateParams params = MessageCreateParams.builder()
    .model("anthropic.claude-opus-4-6-v1")
    .maxTokens(1024L)
    .addUserMessage("What is the capital of France?")
    .build();
```

**Comment 1 (blocking).** The string is a base model ID. In most AWS regions, Bedrock answers an unprefixed ID with HTTP 400, saying that invocation with on-demand throughput isn't supported and asking for the ID or ARN of an inference profile. An inference profile ID puts a prefix and a period before the base ID, and that prefix determines where AWS routes the call through cross-region inference (CRIS).

**Comment 2.** The author proposed `jp` as the prefix. Anthropic's model table gives Claude Opus 4.6 the prefixes `global`, `us`, `eu` and `au`, with no `jp`. Claude Opus 5 (`anthropic.claude-opus-5`) and Claude Sonnet 5 (`anthropic.claude-sonnet-5`) have the same four, so switching to either would not make `jp` available.

**Comment 3 (optional).** If the deployment configuration stores ARNs, the model value can be the profile's complete ARN, shaped as `arn:aws:bedrock:{region}:{account-id}:inference-profile/{inference-profile-id}`.

**Comment 4.** Leave the SDK on major version 2. The latest SDK sends API version `2026-10-21` by default, which Claude Opus 4.6 doesn't support on Bedrock.

**Accepted revision:**

```java
AnthropicClient client = AnthropicOkHttpClient.builder()
    .backend(BedrockBackend.fromEnv())
    .build();

MessageCreateParams params = MessageCreateParams.builder()
    .model("global.anthropic.claude-opus-4-6-v1")
    .maxTokens(1024L)
    .addUserMessage("What is the capital of France?")
    .build();

Message response = client.messages().create(params);
```